Before letting a remote coding job push to her studio's repository, a game developer named Aiko asks a pointed question: if something inside that remote machine went wrong, could it read her GitHub login?

In Anthropic-hosted Claude Code cloud sessions, her GitHub credential is not on that machine. Anthropic stores GitHub credentials encrypted on its servers, and they never enter the session's virtual machine (VM). What the VM holds is a short-lived credential scoped to that one session. When the session talks to GitHub, the traffic passes through an Anthropic proxy, which attaches the GitHub credential on the server side. This design covers Anthropic-hosted environments only; for sessions routed to a self-hosted environment, git credentials are that deployment's responsibility.